Owen runs a team's tooling and wants a log line only when Claude Code condenses a conversation by itself, since developers already know when they asked for it. A PostCompact hook, which Claude Code runs after a compact operation completes, can be narrowed with a matcher, the value that decides which occurrences of an event reach the hook. PostCompact accepts the same two values as PreCompact:

* `manual` fires after someone runs `/compact`.
* `auto` fires after auto-compact, when the conversation reaches the auto-compact window, and also after idle compaction.

Owen picks `auto`:

```json
{
  "hooks": {
    "PostCompact": [
      {
        "matcher": "auto",
        "hooks": [
          { "type": "command", "command": "echo 'automatic compaction' >> compact.log" }
        ]
      }
    ]
  }
}
```

His log will include idle compactions too, because they fall under `auto`. Compactions started with `/compact` won't appear in it.